`OTEL_METRICS_INCLUDE_RESOURCE_ATTRIBUTES` decides whether Claude Code copies the keys of `OTEL_RESOURCE_ATTRIBUTES`, a standard OpenTelemetry variable that Claude Code supports, onto metric datapoint labels. The default is to include them, so the keys are attached with no extra configuration. Setting this environment variable to `false` excludes those keys from the labels:

```bash
export OTEL_METRICS_INCLUDE_RESOURCE_ATTRIBUTES=false
claude
```